**`core.validators` in slack-gif-creator**

`core.validators` is the module of Anthropic's slack-gif-creator skill that checks whether a GIF meets Slack requirements. It offers two functions. `validate_gif` performs detailed validation and returns two values, shown as `passes` and `info`. `is_slack_ready` is the quick check and is used directly as a condition in the skill's example:

```python
from core.validators import validate_gif, is_slack_ready

passes, info = validate_gif('my.gif', is_emoji=True, verbose=True)

if is_slack_ready('my.gif'):
    print("Ready!")
```